**Q: My notes say LaunchNotes' Graph halved the time teams spend in stand-ups. Is that right, and how?**

Yes. Anthropic's case study on LaunchNotes reports that teams using Graph with Claude in Amazon Bedrock cut stand-up meeting time by 50%. The mechanism it names is personalized, automated updates. Graph is LaunchNotes' developer productivity product for engineering teams, and it combines data from GitHub, Jira, and Linear with Claude's analysis. The case study's headline phrases the result as a 50% reduction in meeting time, and its list of workflow results ties that same 50% specifically to stand-up meetings.